**Q: Is "has no result yet" a good enough test for which calls to execute when I rebuild state from Claude Managed Agents history?**

It covers only part of the decision. After a reconnect, sort the calls in the `events.list()` history into three groups:

- **A result already exists.** Don't start the call.
- **Your own record shows that you started it.** Don't start it again, even though history shows no result.
- **Neither applies.** Answer it.

The second group is the one your test misses. It depends on a record that your client keeps of the calls it has started, so maintain one. If your session uses async tools, check their separate reconnection guidance as well.